Two Claude API tools execute in your environment, and a third keeps its memory storage on the client side so that you decide how long the data stays. These are, in order, the bash tool (`bash`), the text editor tool (`text_editor`) and the memory tool (`memory`). A Messages API request on `/v1/messages` can include any of them and remain covered by HIPAA readiness or by zero data retention, whether that is Legacy ZDR or EFS ZDR (Enterprise Frontier Safeguards, in beta).